Nuisance calls keep reaching the front desk of the hotel where Amara handles systems, and she wants a script that maintains the record of what the phones should block. Zoom Phone calls this a blocked list. The granular scopes reference in the Zoom plugin for Claude, in the anthropics/knowledge-work-plugins repository, gives the OAuth scope for each of five endpoints.

Creating a blocked list uses `phone:write:blocked_list`. Getting its details uses `phone:read:blocked_list`, while listing blocked lists uses the plural form `phone:read:list_blocked_lists`. Updating uses `phone:update:blocked_list`, and deleting uses `phone:delete:blocked_list`.

Every one is listed only with an `:admin` or `:master` suffix. If Amara's script only creates and lists, the `:admin` strings for those two endpoints are:

```
phone:write:blocked_list:admin
phone:read:list_blocked_lists:admin
```